After a planned release was cancelled, a release manager at a mobile game studio wants to remove it from Jira Cloud. First he wants to know how many tickets still point at it.

The Jira API reference in the jira-api skill of Anthropic's claude-tag-plugins repository covers both steps. A release is a version, and `GET /rest/api/3/version/{id}/relatedIssueCounts` gives issue counts by `fixVersion` and `affectedVersion`.

For the removal, sending `DELETE` to `/rest/api/3/version/{id}` is the wrong choice, because that method is deprecated on this path. Its replacement is a `POST`:

```
GET  /rest/api/3/version/{id}/relatedIssueCounts
POST /rest/api/3/version/{id}/removeAndSwap
```

`GET` and `PUT` on `/rest/api/3/version/{id}` remain the way to read or update a single version; only the deletion moved to `removeAndSwap`.